Adaptive thinking, set in a Claude API request as `thinking: {"type": "adaptive", "display": "summarized"}`, does not guarantee a `thinking` block in every response. Claude can skip thinking on a simple support ticket, and the response for that ticket then has no such block. Ticket routing code that reads these summaries should allow for their absence.